The office manager of a plumbing company receives individual invoices by email all month, then a month-end statement from each supplier that lists the same purchases again. He wants to hand Claude both piles without any purchase being entered twice.

For this case, the ap-processor skill in Anthropic's Small Business plugin gives Claude a fixed order of work. First, match on vendor plus invoice number, and do it before coding anything, that is, before assigning a bill to an account. When two items match, flag the pair and name both sources, such as the email and the statement. The owner then confirms. A further rule is absolute: "Statements never create entries on their own."

These steps exist because a statement line can carry a different reference from the emailed invoice, and the skill rates duplicate payment as the costliest error in accounts payable.